**Q: I'm getting permission and security errors from a Claude Desktop extension. Our team has Macs, Windows machines and Linux boxes. Is the fix the same everywhere?**

It differs by operating system. On macOS, security warnings should send you to System Preferences > Security & Privacy. On Windows and Linux, confirm that Claude Desktop has the permissions it needs to access the required directories. One more check applies in enterprise environments: verify that your organization's policies enable desktop extensions, the one-click packages that install local MCP (Model Context Protocol) servers.